An operations lead at a travel agency, Ngozi, wants her browsing agent to stay on approved booking sites, attach only files she permits, and pass every action through a check her team controls. Her developer was about to paste these checks into each driver method.

The beta browser toolset (`browser_toolset_20260801`) in the Anthropic TypeScript SDK already has places for them. Before a call reaches the driver, which is the developer's subclass that operates the browser, the SDK runs the developer's hooks in a fixed order:

1. `urlPolicy` runs on `navigate` calls.
2. `filePolicy` runs on `file_upload` calls.
3. `confirm` runs afterwards, on every call.

A `navigate` call therefore meets `urlPolicy` first and `confirm` second, while a `left_click` meets only `confirm`. The SDK supplies no URL policy of its own, so the developer writes the list of approved sites.